"Address scientific skepticism directly" is a recommendation in Anthropic's Enterprise AI Transformation Guide for Life Sciences, and it asks five things of leaders. They should acknowledge past technology disappointments rather than ignore them, commit to measuring actual impact on scientific workflows and not just technical metrics, give scientists clear ways to give feedback and shape the rollout, commit to sunsetting (retiring) applications that don't deliver, and make clear that AI enhances scientific judgment and does not replace it.